# Design note: three error checks in a Python Agent SDK job

This job uses the Python Claude Agent SDK to query Postgres through DBHub, an MCP (Model Context Protocol) server started with `npx`. Its `dbhub.toml` sets `readonly = true`, so the `execute_sql` tool rejects writes. Failures reach the program by three routes, and each route has its own check.

```python
import asyncio
from claude_agent_sdk import query, ClaudeAgentOptions, SystemMessage, ResultMessage


async def main():
    options = ClaudeAgentOptions(
        mcp_servers={
            "postgres": {
                "command": "npx",
                "args": ["-y", "@bytebase/dbhub", "--config", "dbhub.toml"],
            }
        },
        allowed_tools=["mcp__postgres__execute_sql"],
    )

    try:
        async for message in query(prompt="Process data", options=options):
            if isinstance(message, SystemMessage) and message.subtype == "init":
                unavailable = [
                    s
                    for s in message.data.get("mcp_servers", [])
                    if s.get("status") in ("failed", "needs-auth")
                ]
                if unavailable:
                    print(f"Unavailable MCP servers: {unavailable}")

            if (
                isinstance(message, ResultMessage)
                and message.subtype == "error_during_execution"
            ):
                print("Execution failed")
    except Exception as error:
        print(f"Session ended with an error: {error}")


asyncio.run(main())
```

**Check one: the init message.** MCP servers fail to connect for reasons such as a missing installation, invalid credentials or an unreachable remote host. `query()` does not raise in these cases, so the `except` clause would miss them. The job reads the `SystemMessage` with subtype `init` and flags servers whose status is `"failed"` or `"needs-auth"`. A server that is still `"pending"` at that moment needs a later status check.

**Check two: the result subtype.** An error during the run arrives as a `ResultMessage`, here with subtype `error_during_execution`.

**Check three: the try/except.** A single-shot `query()` raises after it has yielded an error result, so the loop must be wrapped even though check two has already reported the problem. The same clause covers a failure to start or reach the Claude Code process, which yields no result message for check two to see.